**Traces (beta) in Claude Desktop on 3P**

Traces are a beta part of the OpenTelemetry export in Claude Desktop on third-party (3P). They provide spans for two kinds of activity: model requests and tool executions. As with the rest of the export, traces are session activity meant for the organization's own OpenTelemetry collector, a path that runs independently of the telemetry sent to Anthropic.